**`new_tab`, `list_tabs`, `switch_tab` and `close_tab` in the browser use tool**

These are the four tab management members of `browser_toolset_20260801`, the Claude API client toolset whose calls your application runs against its own browser. `new_tab` takes no input, opens a tab and makes it the active one. `list_tabs` also takes no input and reports the tab inventory. `switch_tab` needs a `tab_id` and activates that tab, while `close_tab` needs a `tab_id` and closes that tab. The `tab_id` is required on both of those calls.